# Code review: internal tooling against Claude Desktop v18.19841.1

A reviewer checked a team's local MCP server configuration, marketplace plugin and Cowork script against the Claude Desktop release of 2026-12-01.

**Comment 1: relative path in the MCP server's configuration.** The configuration names its data file as `./data/terms.csv`. That release changed the local MCP servers that the app starts, an administrator's included, and most desktop extensions to start in a fixed folder. The folder is home on Linux and `/` on macOS. On Windows it is `System32` for MSIX installs and Claude's program folder for other installs. Replace the value with a full path, such as `/Users/dana/tools/data/terms.csv`.

**Comment 2: command defined only in the marketplace entry.** This plugin has no `plugin.json` of its own, and its one command is defined by name in the marketplace's entry. After the release, a command set up that way can be missing. Ship it as a file in the plugin's `commands` folder to keep it.

**Comment 3: wrong interpreter and a removed tool.** The file `convert.py` starts with `import uno`, and the task runs these lines in Cowork's workspace:

```bash
python3 convert.py
pnmtopng page.pnm > page.png
```

Scripts that import `uno`, `unoserver` or `pyoo` began needing `libreoffice-python` instead of `python3`, so the first line should read:

```bash
libreoffice-python convert.py
```

The second line has to go, because the Netpbm tools, including `pnmtopng`, were removed from the workspace. If any input is a Word 2003 XML file, test it separately, since such files can show as XML or fail to convert.